An operations lead at a small architecture firm has been asked to map every step of bringing new staff into the firm's Anthropic organization by script. Before writing anything, she wants to know what the API lets her do with invitations and where those calls live.

Anthropic's beta organization API groups them as the Invites endpoints, all under `/v1/organizations/invites`. There are four operations:

```
POST   /v1/organizations/invites              Create Invite
GET    /v1/organizations/invites              List Invites
GET    /v1/organizations/invites/{invite_id}  Get Invite
DELETE /v1/organizations/invites/{invite_id}  Delete Invite
```

Create Invite invites a user to join the organization by email. List Invites returns the organization's invites, Get Invite retrieves one by ID, and Delete Invite deletes a pending one. Her plan therefore needs two paths: the bare path for creating and listing, and the path ending in `{invite_id}` for retrieving or deleting a single invite.